**Flag one conversation for recovery, not the whole fleet**

To keep a Claude Opus 5.6 chat usable after its thinking blocks stop matching their history, mark that chat and have the Claude API discard the invalid blocks on its subsequent requests. The `thinking` value below does it, with the beta header `thinking-binding-controls-2026-08-01`:

```python
thinking = {
    "type": "adaptive",
    "block_binding": {"prefix_mismatch_behavior": "drop_block"},
}
```

Other chats shouldn't get it as a way of masking errors, because dropped thinking isn't free of cost. The signal to mark a chat is a 400 error stating that a block `is bound to a different conversation`. That wording means a failed prefix check, named the conversation check in the API reference.